**Q: I like the scheduling idea in Claude Code routines, but I'm not automating Claude Code. I'm building my own cloud-hosted agent on the Claude Platform. Is there something equivalent for me?**

There is: scheduled deployments in Claude Managed Agents. Routines are automations of Claude Code itself, configured once with a prompt, a repo and connectors and then run on a schedule or trigger. For developers building cloud-hosted agents on the Claude Platform instead, Anthropic points to scheduled deployments, which give your own agents the same run-on-a-schedule behavior. The choice follows what you want to run: a routine when it is Claude Code, and a scheduled deployment in Claude Managed Agents when it is an agent you are building.